**The tuning loop is done. Which version do I keep, and which number do I report? My last round has the best train score.**

Neither recency nor train score decides it. At the end of hill-climbing a Claude-powered app on an eval, put the codebase at the version that won on the test split, the cases you score on but don't read while iterating. That may be an earlier round than your last one.

The headline result is the test-score delta between the baseline (your starting point) and that winner. With a train/test split, no extra run is needed, because both numbers already exist from the per-round runs. Improvement on the train split is supporting detail and shouldn't be presented as the claim.